**Tracing a rare disease case: where genetic diagnosis stalls, according to Daniel MacArthur**

Professor Daniel MacArthur of the Centre for Population Genomics explained to Anthropic why many families affected by genetic disorders lack a diagnosis. His account can be followed stage by stage.

1. **The search problem.** Disorders such as muscular dystrophy and cystic fibrosis are each caused by just one or two genetic changes. Diagnosis means finding those changes among the millions of DNA differences present in every person's genome. Each disorder is rare, yet together they affect about one in every 17 Australians.

2. **Sequencing.** MacArthur said this step is not the obstacle, because generating a sequence of all 3 billion letters of DNA is now straightforward.

3. **Interpretation.** Here lies the bottleneck. A small group of experts must pull together information from databases, clinical registries, published literature and computational predictions to interpret a genetic variant. One variant can take many hours, and a patient may have several. "It just doesn't scale," MacArthur said.

4. **The result.** Over half of affected families could not be told clearly which DNA change is responsible. Those families are less likely to get family counselling, less likely to understand their child's future, and much less likely to reach targeted therapies or clinical trials.

5. **Reanalysis.** When the first test gives no answer, many years may pass before it is analyzed again, although new disease genes are published every week. MacArthur called this a compounding problem.

His team was building AI tools with the aim of returning answers to families ideally in hours, in place of years or weeks.